**The `extensions` field of `ClientCapabilities` (MCP 2026-07-28)**

`extensions` is an optional field of `ClientCapabilities` in the Model Context Protocol (MCP) schema, version 2026-07-28. It lists the optional MCP extensions that the client supports. Each key is an extension identifier, such as `io.modelcontextprotocol/oauth-client-credentials`, and each value is a settings object for that extension. An empty object indicates support with no settings. Keys MUST follow the `_meta` key naming rules, with a mandatory prefix.

```ts
extensions?: { [key: string]: JSONObject };
```